Control premium and synergies typically lift precedent-transaction multiples 10-20% above trading comps, according to the Task 3 valuation workflow of Anthropic's initiating-coverage skill in the anthropics/financial-services repository. The two methods there also use different earnings bases. Trading comps are applied to next-twelve-months (NTM) EBITDA, while the median EV/EBITDA of past deals is applied to the target's last-twelve-months (LTM) EBITDA. With the workflow's invented figures, LTM EBITDA of $500M at a 15.8x precedent median implies an enterprise value of $7,900M.